**Worked example: approving a file edit in Claude Code with a screen reader**

A developer who uses a screen reader wants Claude Code to rename a function. She starts a session with screen reader mode on:

```bash
claude --ax-screen-reader
```

The first line is the confirmation `[Screen Reader Mode: on via flag]`. Claude Code then holds off for 3 seconds before drawing the prompt, which gives her screen reader time to finish the line. Any key would end the pause early. For a different length she could set the `CLAUDE_AX_STARTUP_QUIET_MS` environment variable, which needs Claude Code v2.1.217 or later.

She types her request, and a while later the terminal bell rings. In this mode the bell sounds when a prompt or dialog needs an answer, when Claude finishes a reply, and when a tool that ran longer than 5 seconds completes. It is her terminal's standard alert, so muting it would mean changing the bell setting in the terminal application.

This time a file edit approval prompt is waiting. The proposed diff reads as plain text, line by line: removed lines carry `-` and added lines carry `+`, so she hears the change before deciding.

The permission prompt, normally an arrow-key menu, is a numbered list here. Each option is announced on a numbered line, followed by `Select with numbers` and the valid range. She mistypes a number outside the list, and Claude Code states the range again and lets her retry. She enters the right number and presses Enter. The `/effort` slider works the same way, and Escape cancels any menu whose prompt ends with `or Escape to cancel`.

Claude's closing reply includes a table of changed files, which she hears as `Header: value` sentences with no box-character grid.